**`ui/resource-teardown` and `ping` across Claude hosts**

`ui/resource-teardown`, the host's request that an MCP App widget clean up before unmount, is never sent by claude.ai on the web. Claude iOS sends it only when the user navigates away from the conversation. The web app doesn't send `ping`, the liveness check, either. A custom `postMessage` bridge that ignores these requests therefore loses nothing on those two hosts, though the SDK's `App` class remains the recommended option for production.